According to the social-content-engine skill in Anthropic's small-business plugin, Canva Pro/Teams users have no brand-template API access. The skill therefore tells Claude not to pick a template automatically by name, since a wrong guess yields designs in the wrong colors or fonts that the owner must redo manually in Canva. Claude lists candidates from the owner's library and asks:

```
I found 3 templates in your Canva library that could work for feed posts:
1. Square Post - Blue  (last edited March 2026)
2. Summer Promo - Green  (last edited April 2026)
3. Product Feature Card  (last edited Jan 2026)

Which one should I use?
```